Version pinning and a completed manual review checklist are what an architect should count on when custom Skills will run on the Claude API. No automated scan backs up those controls on that path, because Claude Enterprise's scanning feature is limited to claude.ai and Claude Cowork. The unscanned route is the Skills API, `/v1/skills`, and Claude Console uploads count as part of it.